**`io.modelcontextprotocol:kotlin-sdk`**

`io.modelcontextprotocol:kotlin-sdk` is the dependency coordinate of the Model Context Protocol (MCP) Kotlin SDK. A project adds it in `build.gradle.kts` with `mavenCentral()` as the repository. The "Build an MCP server" weather tutorial sets the version to 0.16.0:

```kotlin
val mcpVersion = "0.16.0"

repositories {
    mavenCentral()
}

dependencies {
    implementation("io.modelcontextprotocol:kotlin-sdk:$mcpVersion")
}
```

The latest versions can be checked at https://github.com/modelcontextprotocol/kotlin-sdk/releases.